# Decision Guide: Text, Elicitation or Widget?

The `build-mcp-app` skill in Anthropic's `mcp-server-dev` plugin treats a widget (an interactive component that an MCP server renders inline in chat) as something to justify. Three questions follow from its advice.

**1. Does any signal call for an interface?** The skill lists five:

- The tool needs structured input that Claude can't reliably infer: a form.
- The user must choose from a list that Claude can't rank, such as files, contacts or records: a picker or table.
- An action is destructive or billable and needs explicit confirmation: a confirm dialog.
- The output is spatial or visual, such as charts, maps, diffs or previews: a display widget.
- The user wants to watch a long-running job: progress or live status.

When none applies, skip the widget. Text is faster to build and faster for the user.

**2. Can elicitation do the job?** Elicitation is the spec-native way to collect input from the user; it takes zero UI code and works in any compliant host. It covers a yes/no confirmation, a choice from a short enum, and a flat form with fields like name, email and date. The skill calls a widget overkill for these and says to use elicitation wherever it suffices.

A widget is required for four needs that elicitation cannot meet: a large or searchable list (elicitation offers no scroll or search), a visual preview before choosing, a chart, map or diff view, and live-updating progress.

**3. Must the widget drive a local application?** A file picker that browses the actual local disk, or a dialog that controls a desktop app, points to an MCPB-packaged app. The widget mechanism matches that of a remote app, but the server runs locally inside an MCPB bundle, whose packaging is left to the `build-mcpb` skill.